A gardening-advice app has an agent with a long persona prompt. The developer wants a baseline run on `claude-sonnet-5-6` with no persona at all, while the live agent stays as it is.

Claude Managed Agents (beta) does this in one session create call. Passing `agent` as an `agent_with_overrides` object changes the configuration for that session only. A value for `model` replaces the agent's model object, and `None` (Python's `null`) for `system` clears the system prompt:

```python
override_session = client.beta.sessions.create(
    agent={
        "type": "agent_with_overrides",
        "id": agent.id,
        "model": {"id": "claude-sonnet-5-6"},
        "system": None,
    },
    environment_id=environment.id,
)
print(f"Model: {override_session.agent.model.id}")
print(f"System: {override_session.agent.system}")
```

The response's `agent` is the resolved snapshot with overrides applied, so the two print lines confirm what the session runs with. Because `version` is omitted, the latest agent version is the base, and its tools, MCP servers, and skills are inherited.